`content_block_start` is the streaming event that opens a content block, and according to the Anthropic C# SDK's contributor guide (CLAUDE.md) it sometimes carries the entire block. `redacted_thinking` blocks and the results of server tools and MCP tools arrive complete this way, with no deltas, and new block types keep appearing. Code should therefore default to passing whole blocks through. The opposite case exists too: certain fields, for example a thinking block's `signature`, are absent from the start block and come only as deltas.